**`url_sources` in the `web_fetch` tool config**

`url_sources` is a read-only attribute of the `web_fetch` tool config in the Anthropic Terraform provider's `anthropic_beta_agents` data source. It states which sources contribute URLs that the tool may fetch, and it is always given in the object form. When `url_sources` has not been set, its value is null, and that null allows every source.

```text
items.tools.agent_toolset_20260401.configs.web_fetch.url_sources  (Attributes)
```